Two kinds of material have to be filtered out before retrieved documents are sent to Claude as citable search results: media and empty strings. An image or other non-text item is unsupported, and a text item must have at least some text. What remains is sent as text blocks, each shaped like this one:

```json
{"type": "text", "text": "The default timeout is 30 seconds."}
```

These are the Claude API's rules for items in the `content` array of a `search_result` block.